Birdwatchers upload sighting lists to a hobby app, and an agent writes them a seasonal summary. The developer wants it to check online whether a rare species was reported nearby this month. For now a cron job scrapes a few forums into a file, and the results go stale quickly. The agent runs on Amazon Bedrock with Claude Managed Agents, which is in beta and needs the `managed-agents-2026-04-01` beta header.

The obvious candidate, the built-in `web_search` tool, is ruled out: Amazon Bedrock offers neither that tool nor `web_fetch`, the one that retrieves content from a URL. Live search is still possible there. A Managed Agents agent on Amazon Bedrock can use AWS's Web Search Tool, which it reaches through Amazon Bedrock AgentCore Gateway. The developer sets up that route and retires the scraper, letting the agent run its own searches for recent sightings.